The Benchling connector for Claude is aimed at three groups of users: scientists, informaticians and R&D (research and development) leaders. According to its Claude marketplace listing, the connector gives these people access to "purpose-built research intelligence without leaving their workflow," by bringing Benchling's scientific AI directly into Claude.